A university lab's research engineer, Tomás, inherited several Claude Managed Agents from a colleague. He wants to see how tool execution is permitted for each one, and he goes looking for a single text value that holds the setting.

The schema is shaped differently. In the `anthropic_beta_agents` data source of the Anthropic Terraform provider (`anthropics/anthropic`, public beta), the `glob`, `grep` and `read` tool configs in `agent_toolset_20260401` each have a `permission_policy` block, the permission policy for tool execution. That block has three read-only nested attributes: `always_allow`, `always_ask` and `auto`. For `grep`, the paths are:

```
items.tools.agent_toolset_20260401.configs.grep.permission_policy.always_allow
items.tools.agent_toolset_20260401.configs.grep.permission_policy.always_ask
items.tools.agent_toolset_20260401.configs.grep.permission_policy.auto
```

The paths for `glob` and `read` differ only in the tool name. The schema lists no fields inside `always_allow`, `always_ask` or `auto`, so Tomás has nothing deeper to reference than those three names.